**Restoring files before a Python agent's response finishes**

A Python program using the Claude Agent SDK doesn't have to wait for the stream to end before undoing tracked file edits. Build the client with `ClaudeAgentOptions(enable_file_checkpointing=True, permission_mode="acceptEdits", extra_args={"replay-user-messages": None})`, store the UUID of each prompt you send as the checkpoint, and leave the loop once the files are restored. The call that restores them is `await client.rewind_files(safe_checkpoint)`. Below, `your_revert_condition` stands for a check that you write.

```python
safe_checkpoint = None
async with ClaudeSDKClient(options) as client:
    await client.query("Refactor the authentication module")
    async for message in client.receive_response():
        if (
            isinstance(message, UserMessage)
            and message.uuid
            and message.tool_use_result is None
            and message.parent_tool_use_id is None
        ):
            safe_checkpoint = message.uuid
        if your_revert_condition and safe_checkpoint:
            await client.rewind_files(safe_checkpoint)
            break
```